**Sendcloud in the Claude marketplace**

Sendcloud is a shipping platform with a plugin listed in the Claude marketplace on claude.com, at claude.com/marketplace/plugins/sendcloud-mcp. The listing carries the tagline "Manage your shipping without leaving the chat." It describes the company as "Europe's leading shipping platform, trusted by 30,000+ merchants," which is the listing's own characterization.

The listing says that a merchant connects a Sendcloud account to Claude and can then manage the whole delivery journey just by asking. It names six parts of that journey: orders, labels, tracking, returns, service points and checkout. One condition applies throughout: access follows the Sendcloud permissions that the user already has.

The plugin's functions are listed as tools, each with a name that begins with a prefix for its area. Under the analytics prefix are two tools about transit times. Going by their names, `analytics_analytics_get_carrier_transit_times` retrieves them for carriers and `analytics_analytics_get_shipping_option_transit_times` retrieves them for shipping options. The brands prefix also has two tools, `brands_brands_get_all_brands` and `brands_brands_get_brand_by_id`, the first for every brand and the second for a single brand chosen by ID.

Three further tools each come under a prefix of their own. They are `auth_OAuth2TokenExchange` under auth, `carriers-dp_scp_post_dp_carrier_finalize_order` under carriers-dp, and `compat_scp_post_compat_shipping_options` under compat. The listing gives these names without further explanation.